Helen at the help desk is drafting a checklist for staff whose Claude Desktop is migrating to the Enterprise Admin Console, hoping to head off "my setup is missing" tickets.

Even with automatic import copying earlier work, users set these up again:

- Links on each project's page, and access to a project's folder in Chat
- Design systems added on the computer
- Sidebar pins of sessions and scheduled tasks
- Marketplaces they added, plugins from those marketplaces, and optional organization plugins the migration skipped
- App preferences for the model and notifications
- Per-tool permissions other than turned-off or ask-first choices (those two carry over with Claude Desktop 20.12914.0 or later, except to a connector with a different name)
- "Always allow" choices in Claude tab tasks and in scheduled tasks